**Design note: keeping Claude Code sandbox read exceptions under administrator control**

*Goal.* An organization wants sandboxed commands in Claude Code to read `~/work` while the rest of the home directory is restricted, and it does not want developers' settings files to add exceptions.

*Mechanism.* `sandbox.filesystem.allowRead` re-opens paths that `denyRead` blocks, and its entries can ordinarily merge in from several settings files. The Boolean `sandbox.filesystem.allowManagedReadPathsOnly` changes that. It can be set only in managed settings, the settings an organization deploys, and its default is `false`.

*Configuration* in `managed-settings.json`:

```json
{
  "sandbox": {
    "filesystem": {
      "denyRead": ["~/"],
      "allowRead": ["~/work"],
      "allowManagedReadPathsOnly": true
    }
  }
}
```

This limits reads in the home directory, re-opens `~/work`, and ignores `allowRead` entries found in other settings files.

*Asymmetry.* The key affects allowances only. Claude Code continues to merge `denyRead` entries from every settings scope the session loads, so a developer can still add a denial in user, project or local settings.

*Related effect on repositories.* Even apart from this key, Claude Code can exclude a repository's `allowRead` entries when managed settings or `--settings` include certain keys or a read deny, and a `denyRead` entry is such a deny. A user can cause a partial version of the same result: an `ask` entry (a path requiring approval, v2.1.354 or later) in user settings that blocks reads excludes some repository entries, for example those at or inside the blocked path.

*Claude Desktop.* When the organization sets Claude Desktop's `allowedWorkspaceFolders` policy, Desktop switches `allowManagedReadPathsOnly` on in the settings it passes to Claude Code.